"Once we made the call, getting up and running was a matter of hours, not weeks," said Postman CEO Abhinav Asthana of adding Claude Sonnet. His explanation was that Postman already used Opus 4.6 and that Sonnet shares much of its capability profile, so nothing had to be rebuilt. In Anthropic's case study, the move from evaluating models to a production-ready integration took hours and needed no infrastructure rebuild, and it was done through Amazon Bedrock.